Roughly once a month, and also at the agent's first screenshot, users of Anthropic's computer-use-best-practices quickstart (anthropics/claude-quickstarts) on macOS 15 (Sequoia) or later see an extra prompt. macOS raises it to reauthorize legacy screen-capture APIs, separately from the Screen Recording permission granted to the terminal. Clicking **Allow** is the response the README gives. The prompt is the "bypass the system private window picker" dialog.